Sign in with Claude (Claude Platform, beta) has a same-device rule for apps that wait for the sign-in's result. Desktop, mobile and CLI apps are examples. For such an app, the sign-in must be completed on the device that runs it. If it isn't, someone else can be signed in as the app's user. The rule applies from Step 1 of the flow, where the user is sent to `auth.claude.com` to sign in and approve the app.